Request and response copies can outlast the settings under which they were stored, since reconfiguring a workspace or the organization doesn't remove them. They may sit in your own bucket or in Anthropic-managed storage, in any workspace configured to retain data. Reading one isn't possible for your team unless Anthropic has flagged it for your review or **Safety Case and Transcript storage** is connected. This copying becomes possible once a Claude Platform on AWS organization has access to the Enterprise Frontier Safeguards (EFS) beta.